**Q: Our Claude Enterprise tenant has several organizations under one parent. How do I compare their members and settings without clicking through each one?**

Script it with the Compliance API. It can enumerate linked organizations, members, roles, and directory groups, and it can read each organization's effective settings, meaning the settings in force there.

A Claude Enterprise tenant has one parent organization, the top-level container that centralizes identity. Linked to it are claude.ai organizations and Claude Console organizations. With a key that covers the parent, the directory endpoints (organizations, users, roles, and groups) return data from every linked organization of either kind. These calls need a Compliance Access Key with the relevant scope, and they share the limit of 600 requests per minute for each parent organization with all other `/v1/compliance/*` endpoints.